So that only high-quality review comments reach developers, an AI code review system can use several validation layers. Voting, chain of reasoning and self-critique are among the layers in the system described in Anthropic's case study on Graphite, which also splits complex code analysis into discrete steps. This is the architecture behind Graphite's code reviewer, which is built on Claude.